**A test suite that misses an accidental fallback**

Imagine integration tests meant to fail whenever a router quietly moves a conversation from Claude Fable 5.1 to Claude Opus 5. If they wait for the Claude API to return an error, they pass without noticing, because as of 2026-09-03 a change of model does not fail a request that replays `thinking` blocks. The strict setting the tests lean on was built to expose edits to earlier content. That setting is the `"error"` mode of `prefix_mismatch_behavior`.